# Postmortem: a warehouse assistant on the Claude API gave incomplete stock answers

**Summary.** Our warehouse assistant answers stock questions through the Claude API with one user-defined tool, `get_stock_level`, which our own service executes. Three separate defects in the tool loop produced bad answers.

**Defect 1: only the first call was run.** A manager asked about stock at two sites. The response had `stop_reason: "tool_use"`, the value that tells an application Claude wants client tools run, and it held two `tool_use` blocks. Our handler read one and ignored the other. A response can contain one or more of these blocks, so the handler now runs each requested tool and formats each output as a `tool_result` block.

**Defect 2: the follow-up request lost a turn.** We sent the original messages and the results, but dropped Claude's response. The follow-up request needs all three pieces: the original messages, the assistant's response that requested the tools, and a user message carrying the `tool_result` blocks.

**Defect 3: every exit was treated as success.** The loop itself had the standard shape. It began with a request containing the `tools` array and the user message, and it repeated while `stop_reason == "tool_use"`. Any other value ends that loop, including `"end_turn"`, `"max_tokens"`, `"stop_sequence"` and `"refusal"`. Our code displayed whatever it had at that moment as the finished answer. An exit only tells us that Claude either produced a final answer or stopped for another reason, and handling that other reason is the application's job.

**Actions taken.**

- Iterate over all `tool_use` blocks in a response.
- Append the assistant's response before the results message.
- Branch on `stop_reason` after the loop, and log the value with each conversation.